ICP MCP, the Internet Computer (ICP) integration for Claude, provides 12 tools according to its Claude marketplace listing. In alphabetical order they are `candid_syntax_guide`, `canister_query`, `canister_update_call`, `get_app_principal`, `get_canister_api_doc`, `get_canister_candid`, `get_canister_oql_schema`, `icp_deploy`, `icp_deploy_upload`, `icp_oql_guide`, `list_app_accounts` and `open_app`. The integration connects Claude to ICP applications and Cloud Engines.